`gcloud services enable` turns on both services that a project needs for Claude Models on Google Cloud (Anthropic managed), the Claude API run by Anthropic and reached through Google Cloud:

```bash
gcloud services enable claude.googleapis.com \
  anthropic-managed-claude.cloudpartnerservices.goog \
  --project=my-project-id
```

Replace `my-project-id` with your project ID. The Claude page in the Google Cloud console and **APIs & Services** can also enable both services. Whichever route you take, enabling is a one-time step for each project.